Midway through a credential swap, a manufacturer's Docker Compose host has two containers serving the Claude Enterprise MCP tunnel for its parts-lookup tool. The engineer wants to retire the earlier one, but only if its replacement really connected.

The connect token replacement procedure has a guarded command for this. It runs in the same shell where `OLD` and `NEW` were set to the old and new tunnel clients:

```bash
sleep 5; docker logs "${NEW:?}" 2>&1 | grep "at capacity" ||
  { docker logs "$NEW" 2>&1 | grep "relay authenticated" && docker stop "$OLD" && docker rm "$OLD"; }
```

After a 5-second wait, it stops and removes the old client only when the new client's logs show `relay authenticated` and not `at capacity`. Seeing `relay authenticated` means continue. Empty output means run it again. Empty output a second time, or `at capacity`, means removing the second tunnel client: read `docker logs "$NEW"`, then run `docker rm -f "$NEW"`.